The Claude Security plugin for Claude Code, in beta, takes three steps to start. A user installs the plugin, runs its command, and then picks an option. The command is:

```
/claude-security
```

Three options are offered: Scan Codebase, which covers the whole repository; Scan Changes, which targets a pull request, a single commit or a branch's changes; and Suggest Patches, which turns confirmed findings into patches.